Run setup again and Apply the change are the two ways an existing Claude Enterprise MCP tunnel install continues after its HTTP forward proxy is configured. The first is for a failed setup, which takes precedence over every other case. The second is for a running stack. Both lead to the same follow-up: revoke any setup token, check the tunnel's certificate authorities (CAs), and run the tunnel client's `doctor` check. After a failed setup, also finish the install or procedure that failed, then the rest of the repair you were following.